**VPC Service Controls, IP filtering and IAM deny policies with EFS**

A VPC Service Controls perimeter in Google Cloud needs an ingress rule when you set up customer-owned storage for Enterprise Frontier Safeguards (EFS), the beta Claude Platform feature that keeps Sealed Safety Data in your own bucket. The rule admits Anthropic's accounts, from any source, to `storage.googleapis.com`. IP filtering and IAM deny policies have a related requirement: if your organization uses either one, it must not reach Anthropic's accounts. Both checks belong to the policy review that comes before creating the bucket.